**The misconception test in `k12-lesson-plan-creation`**

The "misconception test" is how Anthropic's `k12-lesson-plan-creation` skill picks the exit ticket, the last phase of a math lesson. Under the test, a student who holds the lesson's primary anticipated misconception must get the exit ticket wrong. An item that such a student would get right is an affirming instance and is swapped for the discriminating one. A lesson distinguishing X from not-X therefore exits on the not-X case, and a lesson fixing a placement habit exits where that habit produces a wrong answer.